# Reading a refusal from /ship: three patterns

When Claude Code's `/ship` (open a pull request and keep working on it) or `/steward` (start that follow-up on an open pull request) prints a message without starting, the opening words identify the problem. Three messages illustrate three different kinds of response.

**The message explains itself.** Text that begins with `/ship didn't start:` or `/steward didn't start:` continues with the thing to check, so read to the end of it. Plan mode is one example: leave plan mode, then run the command a second time.

**The message asks you to choose.** `Nothing started. /ship is a command built into Claude Code` appears when you have another command of the same name, such as one from a plugin. `/steward` has a matching message. What you type next decides which command runs:

```text
/my-plugin:ship
```

A full name like this one, copied from the message or from the `/` menu, runs the other command.

```text
/ship
```

Typing the short name again runs the built-in command, and the same holds for `/steward`.

**The message points to someone else.** `Bundled skills are disabled by your organization's policy` refers to an organization-level control. Ask an Owner to turn on **Plugins and skills**, found at https://claude.ai/admin-settings/skills?tab=policy in the admin settings.